# Worked example: the ten most invoked skills in March 2026

An administrator on a Claude Enterprise plan wants a ranking of the organization's ten most invoked skills for March 2026. The Claude API endpoint `GET /v1/organizations/analytics/skills` can produce it in one request, given an API key with the `read:analytics` scope.

**Step 1: choose the window.** Setting `starting_date` turns on rollup mode, in which the endpoint returns one row per entity aggregated over the whole range instead of figures for a single day. The start is inclusive, is a UTC date in YYYY-MM-DD format, cannot be earlier than 2026-01-01, and cannot be combined with `date`. The end, `ending_date`, is exclusive, so covering all of March requires `2026-04-01`. It is valid only alongside `starting_date`, can be at most today, and can fall at most 366 days after the start.

**Step 2: choose the sort field.** `order_by` accepts `skill_name` (the default), `attributed_list_price`, `distinct_user_count`, `estimated_overage_spend` or `invocation_count`. Any other value returns 400. This ranking uses `invocation_count`.

**Step 3: check the direction.** `order` is `asc` or `desc`. Because `order_by` names a metric here, the direction defaults to `desc`, which gives a top-N ranking with no extra parameter.

```http
GET /v1/organizations/analytics/skills?starting_date=2026-03-01&ending_date=2026-04-01&order_by=invocation_count&limit=10
```

Adding `order=asc` would list the ten least invoked rows instead.

**A variation that fails.** Narrowing this ranking to Claude Code with `filter[]=product:claude_code` returns 400. The endpoint rejects `order_by`, and also `order` sent without `order_by`, whenever the request has `group_by[]` or a filter on `product`, `rbac_group_id` or `user_id`.